A programme manager is copying scores from a validation run into a summary for people who will never see the full report. He wonders which caveats he can trim.

Four must stay, according to the Binder Gauntlet back-tests page (binder-gauntlet/backtests.md in Anthropic's anthropics/life-sciences repository), which says to keep the limits attached when the numbers travel. Negatives are only presumed. The constructs are not the marketed formats; antibodies, for instance, are made single-chain. The surviving reference proteins, 16 marketed or clinical ones on the page's panel, validate no threshold. Structure-predictor confidence is not affinity.

These follow from what the back-tests are. Everything on the page is computed for public reference proteins, none was assayed for it, and nothing there measures binding, expression, stability or safety.